**As I understand it, the lbo-model skill has Claude fall back on standard LBO conventions only when neither the template nor my instructions say how to calculate a cell. Correct?**

Correct. For each cell that needs a formula, Anthropic's lbo-model skill lays out a three-step hierarchy. Step one is the template: an existing formula (verified, then left alone if correct), a comment or note, the row and column labels, or a pattern in neighboring cells. Step two is the user's instructions: a specified calculation method, stated assumptions or special requirements. Standard leveraged buyout (LBO) modeling conventions are step three, used only if neither template nor user specifies. At that step Claude is told to document any assumptions it makes and to ask the user if it is genuinely uncertain.